A network engineer at a solar-panel monitoring company has a mix of things to trust for Claude API traffic: one gateway address, an IPv4 block, and an IPv6 block. To save typing, she thinks about entering one very wide range that contains them all.

The beta IP allowlist for Claude Platform and Claude Enterprise organizations accepts both IPv4 and IPv6. An entry is either a single address or a CIDR range, which is an address plus a prefix length that describes a block:

```
203.0.113.5
203.0.113.0/24
2001:db8::/32
```

Width is capped. An IPv4 range can be no broader than `/8`, and an IPv6 range no broader than `/32`, so something like a `/7` IPv4 block doesn't qualify. Separate entries are the better fit for her three items, and the list has room for up to 1,000 of them.